A real-estate listing writer streams descriptions to agents, and the developer wants to flag those that were cut short and record token counts. She searched the text fragments and the closing event for that information without finding it.

In a Claude Messages API stream, the place to look is `message_delta`. This event carries message-level updates, including `stop_reason` (why generation ended) and usage information. Over raw HTTP, where the stream arrives as Server-Sent Events, it looks like this:

```
event: message_delta
data: {"type":"message_delta","delta":{"stop_reason":"end_turn"},"usage":{"output_tokens":12}}
```

The reason sits in `delta.stop_reason` and the count in `usage.output_tokens`. A value of `max_tokens` would identify a truncated listing. With the TypeScript SDK she can match `event.type === "message_delta"` while iterating, or await `stream.finalMessage()` and read `stop_reason` and `usage.output_tokens` from the assembled message.